After relocating her clinic's practice to a different jurisdiction, Professor Lin needs to update that setting for every practice area at once. She also has a client letter due and wonders whether the same command can draft it.

`/legal-clinic:build-guide`, in the legal-clinic plugin of Anthropic's claude-for-legal repository, does neither job. It does not configure the plugin globally, because each guide it writes applies to one practice area. Plugin-wide configuration, which covers supervision style, jurisdiction and practice areas, is done with another command:

```
/legal-clinic:cold-start-interview
```

The build-guide skill also does not author student work product. The guide it produces is supervisor-facing configuration, not a draft for a client, so Professor Lin's letter will not come out of it.